**Will long quoted passages in citations inflate my output tokens?**

*My search result blocks are big, and each citation Claude returns seems to repeat the whole passage. I assumed everything in the response counts as output. Am I racking up output tokens for those repeats?*

Not for that field. When Claude cites a `search_result` block in the Messages API, the `search_result_location` citation includes `cited_text`, the full text of the block or blocks being cited, and `cited_text` is not counted toward output tokens. A citation that returns a long block therefore adds nothing to the output count through that field.

Splitting large passages into smaller text blocks is still useful for a different reason: Claude cites whole blocks, so smaller ones produce more precise citations.